Trusted sources for Agent Skills come down to two: yourself and Anthropic. Use only Skills that you authored or that you obtained from Anthropic. The reason lies in how Skills work. They extend Claude's capabilities by supplying instructions and code, so a malicious Skill can use that same channel to direct Claude to call tools or execute code in ways that depart from what the Skill claims to do.